**Newest model, still need the header?**

*My agent runs on `claude-opus-5-6`. I expected the latest models to work with Claude Managed Agents without any beta opt-in, so can I drop the header?*

Keep it. Agent configurations in Claude Managed Agents, the reusable and versioned definitions of an agent's model, system prompt, tools, MCP servers and skills, are in beta on every model. The required beta header is:

```text
managed-agents-2026-04-01
```

Model choice doesn't change that requirement. An agent on `claude-opus-5-6` needs the same value as one on `claude-sonnet-4-6` or `claude-haiku-4-5-20251001`. A beta header is what gives you access to an experimental feature before it becomes part of the standard API, and agent configurations are still at that stage.